Gabriel, a solo developer building a product-comparison agent, wants the growing context to be reused between tool steps. His difficulty is that those steps run on the server inside a single API call, so his code has no moment between them in which to intervene.

Prompt caching in the Claude Messages API covers this with one marker. In the Claude Cookbook's agentic search harness, `"cache_control": {"type": "ephemeral"}` on the text block of the user message turns on prompt caching for the whole request, so the server-side tool loop caches between iterations.

```python
messages = [
    {
        "role": "user",
        "content": [
            {
                "type": "text",
                "text": "Which three countries had the largest installed offshore wind capacity at the end of 2023?",
                "cache_control": {"type": "ephemeral"},
            }
        ],
    }
]
```

In the Python SDK, Gabriel can follow cache reads through `cache_read_input_tokens` in each response's `usage`.